A 400 from the Claude API can be triggered by the mere presence of a sampling field, even one that holds its default value. That is how Claude Opus 4.7 and the Opus models after it treat `temperature`, `top_p` and `top_k`. Changing the number does not help on these models, so a request to Opus 4.7 or a later Opus model has to omit all three fields entirely.